The `/create-docker-mcp-tunnel` command in the mcp-tunnels plugin builds a container stack on the user's machine. It contains mcp-proxy (Anthropic's proxy), cloudflared (the tunnel agent) and, optionally, hello-mcp. That third container is a sample FastMCP server, included only if the user has no MCP server of their own to expose yet. When the stack is up, nothing listens on a public port, and the routed server is reachable from Claude at this address:

```
https://<subdomain>.<tunnel-domain>/<path>
```